A typo slipped into a public library's reading-club assistant: the note for the mystery club was filed as "mistery". The developer's fix-up script copies the text to a correctly spelled file and then removes the old one.

One request does this in Claude Managed Agents (beta). The note is a memory, a text document stored at a `path` in a memory store, and UpdateMemory renames or moves it. The request goes to the memory's `mem_...` ID and supplies the new path:

```
POST /v1/memory_stores/{memory_store_id}/memories/{memory_id}
anthropic-beta: agent-memory-2026-07-22

{"path": "/clubs/mystery.md"}
```

UpdateMemory changes `path`, `content`, or both. If the misspelling also appears in the note's text, the script adds the corrected `content` to the same body. When only the wording needs fixing, it sends `content` and leaves `path` out.